Amara is refactoring a large payroll codebase with Claude Code. Her IT team pinned Opus 4.6 with `ANTHROPIC_DEFAULT_OPUS_MODEL`, the variable that sets which model the `opus` alias uses, and left off the `[1m]` suffix, so her sessions get the 200K default. She was about to file a ticket asking for the variable to be changed.

She can reach the 1M context window herself by running this command in her session:

```
/model opus[1m]
```

Claude Code applies the `[1m]` suffix to whichever model the variable names, so Amara stays on the Opus 4.6 version her team chose and the variable stays as it is. Running `/model sonnet[1m]` works the same way for a pinned Sonnet model such as Sonnet 4.6. The suffix is meant only for models that support 1M context.